**Is the project tags Admin API open to everyone?**

*I assumed any account with an Anthropic API key could list project tag values. A colleague says that's wrong. Who actually gets access?*

Your colleague is right. The Admin API for project tags is a beta, and it's offered to eligible Claude Enterprise organizations. That covers List Project Tag Values, the call at `GET /v1/organizations/apps/project_tag_keys/{project_tag_key_id}/values` that returns the values on a tag key's list. If an organization doesn't have access to project tags, the request comes back as `404`. Because the feature is in beta, each request also has to carry the header `anthropic-beta: ce-project-tags-2026-10-09`, and omitting it produces a `404` as well.